**Q: I started defining metrics with Atlan's Analytics Agent plugin and stopped partway. Which piece picks that back up, and what else does it handle?**

The `analytics-build` skill does. In Atlan's Analytics Agent plugin for Claude, it sets up, resumes or hands off metrics on your data, so continuing unfinished work falls within its role, as does handing it off. Atlan's description says to use it for metrics in the `.atlan-analytics/` folder. That covers a metric's details, its SQL or its checks, finding out what is ready, saving, and creating a new workspace. A question such as which of your metrics are ready is one for `analytics-build`.